An operations engineer at a real estate firm gets a ticket: agents giving remote home tours through an embedded Zoom call want virtual backgrounds, and the developers say the web server must add two headers. The site sits behind Nginx, so the change belongs in its configuration.

For Nginx, the "Web SDK Embedding" guide in the Zoom plugin, a partner-built Claude plugin in Anthropic's knowledge-work-plugins repository, puts two `add_header` lines inside a `location /` block:

```nginx
location / {
  add_header Cross-Origin-Opener-Policy same-origin;
  add_header Cross-Origin-Embedder-Policy require-corp;
}
```

These lines set the COOP and COEP headers. The guide requires the pair for cross-origin embedding of a Zoom web SDK with SharedArrayBuffer, and it lists virtual backgrounds, along with 720p sending and gallery view, as features that need SharedArrayBuffer.